**Which bash commands trip the advisor checkpoint?**

*My agent runs `grep` and `cat` a dozen times before consulting. Is it violating the Hard rule?*

It isn't. The Hard rule appears in two system prompt blocks for the Claude API's advisor tool (beta): the coding block for Claude Haiku 4.5 executors and the checkpoint block for Opus executors.

```text
Hard rule: your first write_file, edit_file, or state-changing bash call on a task must be preceded by an advisor call in the same or an earlier turn. Read-only orientation commands (ls, cat, grep, find) are not state-changing. This is a checkpoint, not a difficulty judgment. It applies to one-line edits too.
```

Reading is free of the requirement. The first write, edit, or state-changing command is what needs a prior consult with the stronger advisor model, in that turn or earlier, however small the change.